**The report step of the vulnerability detection agent**

The report step is the last stage of the Claude Cookbook vulnerability detection agent, a Python Claude Agent SDK tutorial from April 22, 2026. It is a single `query()` call made without tools, and it converts the triaged findings into JSON conforming to an explicit schema. The step exists because downstream systems such as issue trackers, dashboards and SIEMs need structured data. In the call below, `collect` is the notebook's helper for gathering the reply text, and `report_options` sets `allowed_tools=[]`.

```python
report_json = await collect(query(prompt=REPORT_PROMPT, options=report_options))
```